An associate at a boutique research firm has found dozens of past acquisitions in a database and needs to narrow them to a usable set for a report. The precedent transactions step of Task 3 in the initiating-coverage skill, in the anthropics/financial-services repository, sets the screen.

It tells Claude to search for 5-10 M&A deals in the same industry from the last 3-5 years. They should be of similar size, defined as 0.5x to 2x the target's size, and the search covers announced and closed deals. The step is optional and applies only if M&A is relevant for the sector or company.

The example table gives each deal a date, target, acquirer, deal value, EV/Revenue and EV/EBITDA on a last-twelve-months (LTM) basis, premium and rationale. A median row closes the table, and the median EV/EBITDA is then applied to the target.